**Q: Our nightly Managed Agents deployment failed, the server paused it, and now `ant apply` won't touch it. We're on `ant` 2.18.0, and no person paused anything. Is this a bug?**

This is expected behavior. From version 2.18.0, the Anthropic CLI's `ant apply` refuses a Claude Managed Agents deployment that was paused or unpaused since its last apply. That holds even when the server did the pausing after a failed run.

The apply needs `--force` to go through. Each time, first check that nobody made other changes to your resources, and only then add the flag:

```sh
ant apply --force deployments/nightly.md
```

A coding agent running the command for you should never add `--force` on its own. It should have you do that check and wait until you say go ahead.